`compact-2026-09-04` is the beta header required for compaction with preserved thinking on Claude Platform, the beta capability that lets thinking blocks in turns kept after an API-written summary stay valid on supported models. In the Anthropic Python SDK, the value goes in the `betas` list of a Messages API call, as in this request to Claude Fable 5.1, where `history` holds the conversation so far:

```python
summary = client.beta.messages.create(
    model="claude-fable-5-1",
    max_tokens=16000,
    betas=["compact-2026-09-04"],
    messages=history[:2],
    compaction={"type": "summarize"},
)
```